**I'm new to the Claude Agent SDK recipes. What is the overall layout of the Observability Agent?**

The Observability Agent is recipe 02 among the Claude Agent SDK recipes in Anthropic's claude-cookbooks repository on GitHub. Its architecture diagram puts the agent in the middle. The user talks to the agent, and two connections lead out from it. One goes to a GitHub MCP Server, the component through which the agent gets GitHub data. The other goes to a set of tools, drawn as a separate group. In the diagram's Mermaid notation, those top-level links read:

```
User[User] --> Agent[Observability Agent]
Agent --> GitHub[GitHub MCP Server]
Agent --> Tools[Tools]
```

The user has a single link, to the agent, and none to the server or the tools.